Claude for Financial Services is Anthropic's solution for financial professionals. It includes Claude Enterprise with specialized capabilities for financial analysis, and it gives users direct access to essential data sources through a unified interface. Professionals use that access when they analyze markets, conduct research and make investment decisions. The product is built for research and analysis, and it is not built to give investment advice.